**A blocked command ran anyway**

Amara, a contractor, wrote a check that rejects certain commands before Claude Code runs them. After she began using a mod, one rejected command went through. She has a Team plan login stored, but her sessions run on an API key.

Her check is a `PreToolUse` hook, which fires before a tool executes. A mod can approve a call that such a hook blocked when the machine lacks managed settings and a `managed-mcp.json` file, and the session doesn't use `/login` credentials for a Team or Enterprise plan. Amara's laptop has neither managed settings nor that file. A session that runs on an API key or a long-lived `CLAUDE_CODE_OAUTH_TOKEN` isn't using that login, even when the login is stored, so her session meets every condition.

Plan mode narrows this: there a mod can approve a blocked call only when it's read-only, so not a file edit.